**Q: The file in claude-for-legal is called seven-category-framework.md, so the product-legal launch review covers seven areas, correct?**

No, it covers eight. The file in Anthropic's anthropics/claude-for-legal repository carries "seven" in its name, but its title is "Eight-Category Launch Review Framework," and the Product Counsel plugin (`product-legal`) uses it as the default when a team has no framework of its own. The categories run in this order:

1. Contractual commitments
2. Privacy
3. Security
4. IP (intellectual property)
5. Third-party interactions
6. Regulatory / sector-specific
7. Marketing claims
8. AI governance

Every one of the eight comes with a key question and a condition under which it is skipped automatically.